**Does the event parser need new cases?**

A comic-book marketplace has a strict parser for events from its Claude Managed Agents sessions, and it throws on any type it doesn't recognize. The team is about to let its pricing agent keep chatting during slow appraisals. Having heard that the agent will write scripts, they expect to add script event types and a panel that displays script output.

Neither applies. With async tools (beta, select models, enabled with `async_tools` set to `{"type": "enabled"}` at session creation), the agent does call tools through short scripts on Anthropic's servers, but no event shows a script or its output. A call that runs emits the same types of events as in any other session.

The part to review is ordering, since events from the agent's other work can land between a call and its result.